# Design note: the limits of Claude Code's `rm` check

**Context.** Before an `rm` or `rmdir` command runs, Claude Code checks whether it targets a critical path, a protected directory such as the filesystem root, the home directory, or the working directory. This note covers what remains when that check doesn't fire.

**The gaps.** The check can miss commands. A missed command is handled like any other Bash command, so whatever approves Bash in the session can let it through silently. Three examples are an allow rule, `bypassPermissions` mode, and the auto-allow mode of the sandbox. The check also applies only to `rm` and `rmdir`, which means that some other approved command can delete the same directories.

**Controls that don't depend on recognition.** Deny rules and sandboxing work regardless of what the check sees.

| Control | What it does | Where it stops |
| :- | :- | :- |
| Deny rule | Blocks a command that it matches | An installed mod can still approve some of those calls |
| Sandboxing | Has the operating system restrict the paths that Bash commands can write to | A sandboxed command can still delete the working directory |

**Decision.** A setup shouldn't count the critical-path check as a replacement for sandboxing. Deny rules cover commands that can be named in advance, and the sandbox limits writes for commands that nobody anticipated. Since the working directory stays deletable inside the sandbox, its contents aren't made safe by sandboxing alone.